`CLIENT_ASSERTION_FILE` takes a file path as its value, and the token lives in the file at that path. In the Python examples for Sign in with Claude (Claude Platform, beta), the file contains the client assertion, a short-lived JWT from your identity provider. Since the file rotates, `client_assertion()` opens it again on every call:

```python
import os
from pathlib import Path


def client_assertion() -> str:
    return Path(os.environ["CLIENT_ASSERTION_FILE"]).read_text().strip()
```